Most of Priya's working day as a dog walker is spent outdoors with only her phone. Between walks she would like to ask Claude to find a client's message in her Hotmail or move an appointment on her calendar, and she wonders whether that is limited to her laptop.

It isn't, though the order matters. The setup happens on the web, where Priya adds the Microsoft 365 connector in Connectors and chooses Personal account. After that, the connector works in Claude for iOS and Android too.

One evening at her laptop is therefore enough to prepare. Once the connector has been added on the web with her personal Microsoft account, she can open Claude on an iPhone or an Android phone and have it search her mail, draft and send email, or manage her calendar.